An engineer building a coding agent wants the sandbox to inspect the agent's HTTPS requests, not just their destinations, and asks what happens when a client opens an encrypted connection.

Anthropic Sandbox Runtime (srt) offers this through `network.tlsTerminate`. When a client sends its proxy a CONNECT for an allowed host that is not listed in `excludeDomains`, srt answers `200` and reads the client's first bytes. If they are a TLS ClientHello, the opening message of a TLS handshake, srt terminates TLS inside the SRT process, on the tunnel's own socket. If the first bytes are not TLS, the tunnel is passed through opaquely, without being decrypted. Setting `refuseOpaqueTunnels` makes srt refuse those non-TLS tunnels instead.